A research fellow writing her first protocol has listed six qualities she wants in volunteers. A site coordinator asks whether someone who meets five of the six can still be enrolled, and the draft gives no answer.

Section 5.1 of the NIH/FDA protocol template, bundled with the clinical-trial-protocol skill in Anthropic's anthropics/healthcare repository, resolves it. Inclusion criteria are the characteristics that define the population under study, the criteria that every potential participant must satisfy to qualify for study entry. The protocol should state that individuals must meet all of the inclusion criteria to be eligible and then list each criterion. The template's customizable example opens this way: "In order to be eligible to participate in this study, an individual must meet all of the following criteria:". The fellow adds that sentence above her numbered list, so five of six does not qualify.